A change lead at a beauty retailer has to address a room of merchandisers and marketers who distrust the company's new initiative. What can she credibly promise? Anthropic's Enterprise AI Transformation Guide for Retail, which treats such skepticism about AI as legitimate, recommends several commitments. She can acknowledge past technology disappointments openly. She can commit to measuring actual impact on customer experience and sales, not just technical metrics. Employees should get clear mechanisms to give feedback and influence implementation. The company should commit to sunset, meaning retire, AI applications that don't deliver on their value proposition. The guide also advises emphasizing that AI enhances human creativity in merchandising and marketing rather than replacing it, a point aimed directly at this audience's work.